**Redis Development plugin: documentation lookup**

The Redis Development plugin in the Claude plugin marketplace does more than supply Redis best practices. It also offers live lookup of the official redis.io documentation. According to its listing, this lookup comes in addition to the plugin's guidance on data structures, the query engine, vector search, caching, and performance optimization.